# On-call runbook: a continue request on a thread returns an error

**Scope.** Services that call the Claude API with message threads and Resumable Messages (beta). A continue request is the request that resumes a paused turn on a thread by sending the resumption token.

**Step 1: classify the error.**

| Error | Where the handling is defined |
|---|---|
| `error_code` starts with `thread_` | The message thread error table, plus steps 2 and 3 |
| `resumption_` code | Resumable Messages troubleshooting |
| 429 | Resumable Messages troubleshooting |
| 5xx | Resumable Messages troubleshooting |

**Step 2: if you receive a newer response, adopt it.** Treat it as the next response of the turn. When that response paused, switch to its token and use it from then on.

**Step 3: if you resume with the full conversation, send everything.** You can do so in a new thread or without `thread`. Include `system`, `tools`, the earlier turns, the complete blocks, the same token and the same beta headers. A new thread doesn't lift the limit on which fields can change when resuming.

**Data you need on hand.** The thread stores the complete blocks and the service keeps the token, but a thread's server storage expires long before the token does. Step 3 therefore draws on the service's own copy of the conversation and the complete blocks.

**Header check.** Every request of the thread carries `message-threads-2026-08-12` and `resumption-2026-10-08`.

**No token in the logs.** A response on a thread might not get a token. Follow the Resumable Messages guidance for a response that has no token.